**`active-share-change` and `peer-share-state-change`**

`active-share-change` is an event in the Zoom Video SDK for Web that fires when someone starts or stops sharing a screen. Its payload is `{ state: 'Active' | 'Inactive', userId }`. A second event, `peer-share-state-change`, fires when a peer's share state changes and carries `{ action: 'Start' | 'Stop', userId }`. Both include `userId`, but the first reports a `state` field and the second an `action` field. The partner-built Zoom plugin in anthropics/knowledge-work-plugins lists both among its key screen-share events.

```javascript
client.on('active-share-change', async (payload) => {
  const { state, userId } = payload;
});
```